**GitLab connector in new and existing Claude Tag threads**

The GitLab connector reaches Claude Tag threads in two ways, depending on when the thread began. New threads pick up the connector on their own, in channels where the connector is on. An existing thread does not do so automatically; there, the user asks Claude to use the service by name, which in this case means mentioning GitLab in the request.